# Message to a new teammate: trying Claude Managed Agents this week

Hi Sam,

You asked how to get a first agent running on Claude Managed Agents, and where its tools will execute once it does.

Since you already have a page to onboard from, put its address after the onboarding subcommand:

```
/claude-api managed-agents-onboard https://...
```

Don't expect the usual interview in that case. When a URL follows the subcommand, the page it names takes the interview's place.

If you would rather start from a ready-made template, pass a quickstart name where the URL was. For example:

```
/claude-api managed-agents-onboard deep-researcher
```

That form onboards you from the `deep-researcher` quickstart template.

On your second question: every time the agent runs, that run is called a session. For each session Anthropic provisions a sandboxed container, and the agent's tools execute in it. So when the agent uses a tool such as `write` or `grep` during your first test, the work happens in that session's container. Start the agent again tomorrow and you have a second session, with a container provisioned for it.

There is one exception to remember. The environment is the configuration that defines the agent's sandbox, and if it is `self_hosted`, the tools execute on our own worker and not in a container from Anthropic. Look at which kind of environment you are using before you go searching for where a command ran.

Send me the agent's description once you have it, including whether a person, an event or a schedule starts it.